**Release pipeline stages and what a blocking scan risks**

A Plugins API release pipeline has two stages, the setup and each new build, and a content scan that blocks a version matters differently in each. During the setup the plugin may not be pinned yet, and if it is not, members can lose it after an upload. At a new build the plugin is pinned, so members keep the served version, the one currently delivered to them, while you deal with the blocked one.